**Timeline: How J.Crew's Style Advisor Went from Plan to Launch**

Style Advisor is J.Crew's AI stylist, which recommends complete outfits in place of individual products. J.Crew's team built it with Claude Code and drew on several Claude models, from Fable to Haiku, giving each one the work it does best. The stages ran in this order.

1. **Planning.** J.Crew's product team worked out how Style Advisor should reason like a stylist. For this step it used Claude Fable 5.1, Anthropic's model for complex, open-ended work.

2. **Prototyping.** The same product team then built a working prototype. It did so with Claude Opus 5.5 in Claude Code.

3. **Production.** The prototype passed from the product team to J.Crew's engineers, who took it to production.

4. **Launch.** On November 12, 2026, Style Advisor went live on JCrew.com, where it helps customers shop by complete outfit.

5. **Live conversations.** Two other models serve customers in each conversation. Claude Sonnet 5.5 plays the part of the stylist and decides each step of the response. Claude Haiku 5.5 takes on quick, focused tasks, which is what lets Style Advisor answer quickly.

Four Claude models therefore appear along the way. Claude Fable 5.1 and Claude Opus 5.5 belong to the stages before launch, and Claude Sonnet 5.5 and Claude Haiku 5.5 are at work whenever a customer talks to Style Advisor.